An old setup note tells Ingrid, a platform engineer, to pin the model that Claude Code's agent team teammates use when her prompt names none. She copied the line into `~/.claude.json` on a current install, saw no change, and cannot find a matching row in `/config`.

The note describes `teammateDefaultModel`, a global config key that Claude Code removed in v2.1.234 along with its `/config` row **Default teammate model**. Setting it has no effect on current versions.

Through v2.1.233, the key set the model for agent team teammates whose model the prompt didn't name. It accepted a model alias such as `"sonnet"`, a full model ID, or `null` to follow the lead's model, and it was unset by default. Ingrid's line only does something on v2.1.233 and earlier.